**From upload to summary in the Claude Python SDK**

Getting a summary of a PDF through the Files API takes two calls. The first stores the PDF and returns an object with an `id`. The second, a Messages API request to `claude-opus-5-6` here, refers to that stored PDF. The field changes its name between the calls: what the upload response calls `id` is what the request calls `file_id`.

```python
uploaded = client.files.upload(
    file=("document.pdf", open("/path/to/document.pdf", "rb"), "application/pdf"),
)
file_id = uploaded.id

response = client.messages.create(
    model="claude-opus-5-6",
    max_tokens=1024,
    messages=[{"role": "user", "content": [
        {"type": "text", "text": "Please summarize this document for me."},
        {"type": "document", "source": {"type": "file", "file_id": file_id}},
    ]}],
)
```